Subagents, sessions on Bedrock, Vertex and Foundry, and sessions with telemetry off all gained a capability in version 0.3.347 of the Claude Agent SDK for TypeScript, provided that two conditions hold. The session needs streaming input, and it needs this setting:

```bash
CLAUDE_AUTO_BACKGROUND_TASKS=1
```

The capability added under those conditions was MCP tasks, where MCP is the Model Context Protocol.